**Q: Our compliance review app uses Claude to auto-review reports. It flags issues one by one but misses contradictions between different parts of a report. What would help?**

Turn on adaptive thinking for the auto-review call. Adaptive thinking lets Claude reason before it answers and decide dynamically when and how much to think, and on Claude Opus 5 it is on by default. In a production app, it makes the difference between an agent that finds problems one at a time and an agent that connects them. In a compliance review app, it lets the agent reason across report sections. An example catch is a wind load spec in section three that conflicts with the material spec elsewhere in the document.